**Intended limits and enforced limits**

A limit that exists only as wording in a system prompt doesn't count when classifying an offering built on Claude. Suppose a shopping assistant's prompt tells Claude to return only catalog listings, and nothing else in the product holds it to that. Claude Platform recognizes a restriction on instructions or on output only when the product enforces it through guardrails. With an enforced limit on either side, or on both, the offering is non-promptable. With both sides open-ended, it is promptable.